**When an MCP server's behavior doesn't follow the Claude Code allowlist**

A claude.ai connector may be available in a desktop app local or SSH session even though no allowlist entry names it, because the allowlist isn't applied to those connectors there. In a cloud session, a connector's URL can differ from the one written in a `serverUrl` pattern, so the pattern fails to match. Certain servers, such as the built-in `ide` server Claude Code connects to in a running VS Code or JetBrains IDE, bypass the check altogether. All three are known limits of Claude Code's `allowedMcpServers` list.